Most Claude Managed Agents webhook events (beta) hold only a `type` and an `id`, which sends the handler off to fetch the object. That step makes no sense after a deletion, since the resource is gone. A handler should accept the notification as the last word, with no follow-up fetch, for `agent.deleted`, `deployment.deleted`, `environment.deleted`, `session.deleted`, `vault.deleted` and `vault_credential.deleted`.